An agent built on the Claude API may need to keep rarely used tool definitions out of context without changing its tool list partway through a conversation. Changing `tools` in flight costs a restarted prompt cache, plus invalid thinking blocks on Claude models that run the preserved-thinking check for edited history. The approach that remains valid is to declare every tool from the first request and let tool search load the rarely used definitions on demand. The setting placed on those tools is `defer_loading`.